**Two customers, two team layouts**

At one customer, engineering and support both work in the same Claude organization. At another, engineering and support each have an organization of their own. A developer who wants these customers to pay for their Claude API usage needs one record for the first customer and two for the second. Those records are user profiles in Linked billing (beta). Since the customer selects the organization at the moment of approval, the developer learns which layout applies by asking the customer how their teams use Claude organizations.